A churn dashboard at a music-lesson scheduling company charts why studios stopped paying for Claude usage from their own accounts. Its parser maps each reason to a fixed list of labels and throws an exception on anything outside the list, which would take the whole chart down.

The reason comes from `last_revoked_reason.type` in Linked billing, part of Claude Platform OAuth. A connection is the record that ties a customer's Claude organization to a user profile, and this field says why one ended. Claude Platform OAuth is a Beta Service, so endpoints, parameters and behavior can change during the beta.

Code that meets a `last_revoked_reason.type` value it doesn't recognize should treat it as `other`. The parser's default branch should return `other` in place of the exception, and the chart then counts that studio in the `other` group.